`CLAUDE_CODE_PROCESS_WRAPPER`, which names a corporate launcher for Claude Code v2.1.208 or later (ignored on Windows), belongs in the `env` block of a settings file so that the detached background service inherits it:

```json
{
  "env": {
    "CLAUDE_CODE_PROCESS_WRAPPER": "/opt/corp/launcher"
  }
}
```

For one machine, add the block to `~/.claude/settings.json`. For every machine in an organization, put it in managed settings. A shell `export` isn't enough, because the background service starts on demand, outlives the shell, and never re-reads shell profiles.